**Mentor's reply: "I enabled EFS with the Admin API. Where is my user profile?"**

*The message.* "I used the Admin API to turn on Enterprise Frontier Safeguards (EFS) for our workspace on Claude Platform. We answer No on the end-user question and hold our key and bucket, so I expected one user profile for the whole application to be ready. What do I do now? A sister team on Claude Platform on AWS wants to copy my steps."

*The reply.* Start by finding out whether your application already has a user profile approved for the whole application. If it does, stay with it. That holds even if some setup step creates a second profile, because one approved profile is all this path needs.

If there is no such profile, making one is your job. Turning on EFS with the Admin API puts you in the same position as someone whom the Claude Console never asked about end users: create an `application` user profile, then request EFS approval for it.

That request goes to people. Ask your Anthropic account team for the approval, and go back to them when you want to follow up on it. If your company has no account team, contact the Anthropic sales team at https://claude.com/contact-sales.

Please tell the sister team not to copy you yet. The whole-application path is for Claude Platform. Claude Platform on AWS counts as a cloud platform here, and on any cloud platform the first move is to ask the account team before creating any user profiles.